A product manager has a PNG chart from a competitor's presentation and would like to know whether recent news supports what it shows. That job needs an agent that can both look at a picture and search online.

In the Claude Agent SDK for Python, listing two tools in `ClaudeAgentOptions` covers it: `allowed_tools=["WebSearch", "Read"]` enables web search along with image and document analysis. The Claude Cookbook's research agent uses them in sequence. Its first query has the `Read` tool analyze the chart, and a follow-up query on the same `ClaudeSDKClient`, which preserves context, searches for confirming or contextual data.

```python
from claude_agent_sdk import ClaudeAgentOptions, ClaudeSDKClient

async with ClaudeSDKClient(
    options=ClaudeAgentOptions(
        model="claude-opus-5-5",
        cwd="research_agent",
        allowed_tools=["WebSearch", "Read"],
        max_buffer_size=10 * 1024 * 1024,
        setting_sources=[],
    )
) as research_agent:
    await research_agent.query("Analyze the chart in research_agent/projects_claude.png")
    async for msg in research_agent.receive_response():
        print(msg)
    await research_agent.query("Search for recent news that validates these findings.")
    async for msg in research_agent.receive_response():
        print(msg)
```